**I thought you had to follow the event stream to learn anything about a Managed Agents session. Is there a one-off way to get its usage?**

A single request does it. `client.beta.sessions.retrieve(id)` in the TypeScript SDK returns the details of a Claude Managed Agents session, and the returned object exposes both `status` and `usage`. Pass the session ID, which starts with `sesn_`:

```typescript
import Anthropic from "@anthropic-ai/sdk";

const client = new Anthropic();

const session = await client.beta.sessions.retrieve("sesn_011CZxAbc123Def456");
console.log(session.status, session.usage);
```

No open stream is involved in this call. The `status` field also works as a check in code, for example `session.status === "terminated"` to see whether the session has terminated.